**OpenAI Agents SDK primitives and their Claude Agent SDK counterparts**

The core primitives of a single-agent OpenAI Agents SDK app each have a replacement in the Claude Agent SDK for Python:

| OpenAI Agents SDK | Claude Agent SDK |
|---|---|
| `@function_tool` | `@tool` |
| `Agent` | `ClaudeAgentOptions` |
| `@input_guardrail`, `@output_guardrail` | Plain pre- and post-checks |
| `Runner.run` | `ClaudeSDKClient` |

The mapping was shown in a Claude Cookbook notebook published March 9, 2026, which pinned `openai-agents` to 0.9.3. That package is pre-1.0 and its API changes frequently, so re-verify the `Agent`, `Runner` and `@function_tool` signatures on other versions.